`getShareUserList()` and `getActiveShareUserId()` are media-stream methods in the Zoom Video SDK for Web, the package imported from `@zoom/videosdk`. The first returns who is currently sharing a screen. The second returns the user ID of the active sharer. Both are called on the stream obtained from `client.getMediaStream()`.

```javascript
import ZoomVideo from '@zoom/videosdk';

const stream = client.getMediaStream();
stream.getShareUserList();
stream.getActiveShareUserId();
```